The Legal Productivity Plugin from Anthropic comes with default playbook examples that reflect U.S. legal positions and jurisdictions, namely Delaware, New York and California. A playbook here is the set of standard legal positions the plugin works from. Users who operate under a different legal system, such as the EU, UK, Netherlands or Australia, must customize the playbook in `.claude/legal.local.md` before relying on the plugin's analysis. The customized file has to reflect that jurisdiction's specific legal requirements, standard contract terms and compliance obligations.